A DevOps lead at a retailer owns the company's GitHub organization and is an Owner in its Claude organization, so she expects linking GitHub for Claude Tag to take one click. The organization's row is in the table, but the button she was told to press has been replaced by one that mentions single sign-on.

On **Organization settings > Git providers**, an **Authorize SSO** button in place of **Link** means her GitHub token isn't authorized for that GitHub organization's single sign-on (SSO). Clicking it opens github.com, where she authorizes the token. That step alone doesn't complete the link. After returning to the Git providers page, she still has to link the organization. Once it is linked to the Claude organization, its **Status** column shows **Connected**.